A core facility scientist has explained her imaging protocols to Claude many times. Now a new hire needs the same background, and she also wants to try the material in a different AI tool. Retyping it all seems wasteful.

A folder of files that Claude can open is the better home for this context. It contains exactly what she places in it, and she can share it with the new hire or carry it over to another tool. That differs from Claude's memory, the notes Claude takes between chats, where Claude chooses what is kept. The cost of the folder is upkeep: she has to keep it up to date herself, so when a protocol changes, the file describing it needs to be revised as well.